Switching the header also drops the word `Bearer`, which can surprise someone configuring a model gateway for a self-hosted Claude Managed Agents server (`inference.provider: gateway`). Out of the box, the gateway gets `Authorization: Bearer <credential>`. Once another header is named, such as `X-Team-Key`, the gateway gets `X-Team-Key: <credential>` with nothing in front of the credential. The header name comes from `inference.credentials.send_as.header` (`CMA_INFERENCE__CREDENTIALS__SEND_AS__HEADER`). If the gateway expects a leading word under that header, supply it in `inference.credentials.send_as.scheme` (`CMA_INFERENCE__CREDENTIALS__SEND_AS__SCHEME`).